Giovanni Kapoor, a solo developer, notices his gardening-advice agent saved a wrong frost date. He has an Anthropic API key and a terminal open, and he would rather fix this with one command than write a script.

The Claude API's beta Delete a Memory endpoint removes one memory from a memory store. With the store's `memstore_...` ID in `MEMORY_STORE_ID`, the memory's `mem_...` ID in `MEMORY_ID` and his key in `ANTHROPIC_API_KEY`, he runs:

```bash
curl https://api.anthropic.com/v1/memory_stores/$MEMORY_STORE_ID/memories/$MEMORY_ID \
    -X DELETE \
    -H 'anthropic-version: 2026-10-21' \
    -H 'anthropic-beta: agent-memory-2026-07-22' \
    -H "Authorization: Bearer $ANTHROPIC_API_KEY"
```

The key is sent as a bearer token in the `Authorization` header. This command includes no `expected_content_sha256` query parameter, so it deletes the memory unconditionally. A 200 response with `type` set to `"memory_deleted"` confirms the removal.